**Changing every size at once in the commerce-agents merchant agent**

Taking a whole product line off sale, or returning it to sale, needs only one id in Anthropic's commerce-agents merchant agent: pause or activate on the family id applies to all of its variants, and either write also accepts a single variant. Raising the price of every size works otherwise. "All sizes up 5%" has to be expressed as a separate item for each variant, because price updates, like restocks, require a variant id. Send one of those with the family id and the executor holds the write, directing the agent to the variant ids instead.